**`BashCodeExecutionOutputBlock` and `BashCodeExecutionOutputBlockParam`**

`BashCodeExecutionOutputBlock` is an object in the Claude Messages API with two fields: `type`, fixed to `"bash_code_execution_output"`, and `file_id`, a string. Its request counterpart, `BashCodeExecutionOutputBlockParam`, has the same `type` value and the same `file_id` string. On `BashCodeExecutionOutputBlock`, the `type` field also has `bash_code_execution_output` as its default. The `file_id` below is a placeholder.

```json
{
  "type": "bash_code_execution_output",
  "file_id": "..."
}
```